**Q: What do the blue and orange badges on my Claude Code tabs in VS Code mean?**

They are status indicators that Claude Code 2.0.73 (December 19, 2025) added to the tab icons in VS Code. A blue badge shows pending permissions, so that tab has a permission request waiting for your answer. An orange badge shows unread completions, meaning work in that tab has finished and you haven't read the result yet. With several tabs open, blue marks the ones that need a decision and orange marks the ones with something new to read. The release listed these badges as a VS Code addition.